Environment lifecycle actions on Claude Platform on AWS are the AWS IAM permissions for creating, listing, changing, archiving and deleting Claude Managed Agents environments. Their routes are:

```text
CreateEnvironment   POST   /v1/environments
ListEnvironments    GET    /v1/environments
UpdateEnvironment   POST   /v1/environments/{id}
ArchiveEnvironment  POST   /v1/environments/{id}/archive
DeleteEnvironment   DELETE /v1/environments/{id}
```

AWS CloudTrail assigns the Data event type to each of these calls. Every environment work route, meaning the routes under `/v1/environments/{id}/work`, is logged as a Data event as well.